**Publish, change, delete: developer actions on a Linked billing app**

Publishing, changing, and deleting are three actions that the developer of an app can take when that app uses Linked billing in Claude Platform OAuth. The developer can publish the app, can make changes to it, and can remove it by deleting it. All three actions belong to a Beta Service, which is prerelease software. During the beta, the endpoints, parameters, and behavior of Claude Platform OAuth can change, and the service might not be suitable for production use.